Reliability is one advantage that citations, the Claude API feature for linking claims to document passages, has over asking for sources in a prompt. The API itself parses each citation into a structured response format and extracts the quoted passage, the `cited_text` field, directly from your documents. Because of that processing, every citation is guaranteed to contain a valid pointer to the documents that you provided.